`sandbox.filesystem.allowManagedReadPathsOnly` is a lock for the Claude Code sandbox, the layer that confines the shell commands Claude runs. When a platform team sets it to `true` in managed settings, deployed by MDM or the admin console, an `allowRead` entry in an engineer's own settings can't reopen paths that the managed settings deny.

```json
{
  "sandbox": {
    "filesystem": { "allowManagedReadPathsOnly": true }
  }
}
```